**ZDR and the Message Batches API: eligible or not?**

Not eligible. Zero data retention (ZDR) doesn't cover Claude's Message Batches API. The reason lies in how the feature works: you submit a group of Messages API requests, they are processed asynchronously, and you come back later for the results. That delay requires storage, and the data is retained for 29 days. The same 29-day figure shows up in the download window, since batch results are available for 29 days after the batch is created. After that period you can still view the batch, but you can no longer download its results.